The organizer of a monthly book club app wonders whether members should simply receive a link that opens the call, or whether the call should appear inside the app itself.

That decision has its own guide in the partner-built Zoom plugin for Claude (repository anthropics/knowledge-work-plugins). The `zoom-general` skill's use-case index lists "Meeting Links vs Embedding" at `use-cases/meeting-links-vs-embedding.md`, which helps choose between distributing the meeting's `join_url` and embedding the meeting with an SDK.

Should embedding win, the index offers guides by platform. "Embed Meetings" covers placing the Zoom meeting experience in an app in general. "Web SDK Embedding" targets browser-based web apps. "Electron Meeting Embed" handles an Electron desktop application. "React Native Meeting Embed" puts the Meeting SDK into React Native apps. The organizer's developer picks whichever matches how the club's app is built.